Financial Analysis showed up where Software Engineering was wanted. That was the outcome of a query for the incident ID "INC-2023-Q4-011" against a document whose Cybersecurity and Software Engineering sections discuss the incident. Cybersecurity was retrieved correctly, but the other result was unrelated content. The method behind this result was semantic search used alone, meaning retrieval by embeddings, in the retrieval-augmented generation (RAG) example of the Claude Academy course "Claude with Amazon Bedrock".